**Q: No Billing tab in my admin portal nav. Why? (Claude for government)**

The Billing tab in the Claude for government organization admin portal shows up only when two conditions both hold. First, the billing account must be active. That account is the funding pool that pays for one or more organizations in your tenant. Second, your own organization must be active on that account. If either condition isn't met, the tab stays out of the navigation. An active account alone isn't enough if your organization isn't active on it. Your tenant administrators arrange funding with Anthropic, and they are the people to contact about credits or spend caps.